The `Authorization: Bearer` header is how a request authenticates to Claude Models on Google Cloud (Anthropic managed), the Claude API run by Anthropic and reached through a Google Cloud project. The header holds a Google OAuth 2.0 access token, and that token has the `https://www.googleapis.com/auth/cloud-platform` scope. Every request carries it.